**Q: Jotform Survey Builder for Claude: what's included?**

Jotform's Survey Builder plugin for Claude includes six named pieces for survey work:

- `create-survey` makes a new styled survey from an idea.
- `edit-survey` changes a survey's questions, order or design.
- `find-surveys` browses or finds survey forms.
- `share-survey` shares the checked respondent link or manages survey collection, including publication.
- `show-survey` previews one survey without changes.
- `survey-results` explores responses, ratings, recommendation scores, themes and individual replies.

The Claude marketplace listing also includes a Survey Builder entry that connects to `mcp.jotform.com`.